An engineer installing the connection stack for an airline crew-rostering assistant sees the installation step fail while authenticating. She wants to know what credential is being presented and what could be wrong with it.

In MCP tunnels on Claude Platform, a research preview feature, this step is the setup component. On Helm it is a Job, and on Docker Compose it is the `setup` service. It authenticates to the Tunnels API by exchanging an OIDC JWT through your federation rule.

A failed exchange has the same failure modes as in Workload Identity Federation, so that feature's troubleshooting guidance applies. The five things to examine are:

- subject
- audience
- issuer
- JWKS
- lifetime

On Helm, she can read the failed Job's output with `kubectl logs job/mcp-tunnel-setup -n mcp-tunnel`.